In the database behind a fitness-coaching agent, each saved secret gets one row with one ID. The developer then writes a function to fetch a secret's record from Anthropic by that ID alone and cannot find a URL that takes it.

Claude Managed Agents (beta) organizes secrets in two levels. A vault is the container, and credentials are the individual secrets stored inside it. Every credential endpoint is nested under `/v1/vaults/{vault_id}/credentials`, so the vault's ID is part of each request path. Addressing a single credential takes both IDs:

```
GET /v1/vaults/{vault_id}/credentials/{credential_id}
```

The table needs a second column for `vault_id`. Creating, listing, updating, deleting, archiving and MCP OAuth validation all use the same prefix. The Python and TypeScript SDKs mirror the nesting with `client.beta.vaults.credentials`, and they add the `managed-agents-2026-04-01` beta header automatically.